**Q: Zero to first API call with Claude in Microsoft Foundry: what comes first, the model or the key?**

Neither one. The resource comes first, and the steps run in a fixed sequence:

1. Open the Foundry portal at `https://ai.azure.com/` and create a Foundry resource, or select an existing one.
2. Write down the resource name. It fills the `{resource}` slot in endpoints like `https://{resource}.services.ai.azure.com/anthropic/v1/*`.
3. Deploy a Claude model inside that resource. A deployment is the model instance that your API requests call.
4. When provisioning finishes, open the deployment and go to its **Details** tab. **Target URI** is your endpoint URL, and **Key** is your API key.

With those two values in hand, you can start sending requests.